**Q: Want a clean slate for Claude's memory in Claude Desktop 3P. How, and what survives?**

Use **Reset memory**, available in Claude Desktop 7.37095.0 or later on third-party (3P) deployments where sessions run on the device. Open **Settings > Your Claude**, turn off **Use memory in sessions**, and select **Reset memory** when the app asks how to turn memory off.

The app then turns memory off and deletes the notes that Claude uses in tasks, chats, and projects on that device. Two things stay: the `CLAUDE.md` instructions file, and any notes that Claude saved on that device for a different organization. Sessions you started earlier also keep what Claude already read from the deleted notes.